**Q: To have Claude Cowork learn my style, I planned to write a long, detailed brief and hand over only my five best pieces. Good plan?**

Go simpler on both counts. The starting prompt is one sentence:

```
Read my sent messages and tell me about my tone and writing style.
```

A short, open ask like this gets you a first read on your voice quickly, and you can sharpen it from there. As for the material, let Claude read what you actually sent instead of a curated best-of. Your real writing is the corpus, and reading it lets the profile catch your real habits. The profile is then saved as your custom `/my-voice` skill.